An intranet widget at a mining company should show the newest colleagues with Claude access, and clicking a name should open that person's details. The prototype relies on a spreadsheet that someone updates by hand.

Two Admin API reads replace the spreadsheet for a Claude Enterprise (claude.ai) organization. `GET /v1/organizations/users` lists members with the most recently added first, which suits the widget without extra sorting. `GET /v1/organizations/users/{user_id}` returns one member by ID for the detail view. An Enterprise Admin API key with the `read:members` scope covers both. In the Python SDK, with that key in `ANTHROPIC_API_KEY`:

```python
import anthropic

client = anthropic.Anthropic()

for member in client.organization.users.list(limit=20):
    print(f"{member.id}: {member.email} ({member.role})")

user = client.organization.users.retrieve("user_01AbCdEfGhIjKlMnOpQrSt")
print(f"role: {user.role}")
```

Iterating fetches further pages automatically, so `limit` sets the page size rather than the total.